`status` is absent from local sessions in Anthropic's Compliance API, the sessions that users run on their machines or in Claude add-ins. The local list and retrieve endpoints return this metadata:

- owner, as `user.id` and email address
- organization
- workspace
- `product_surface`
- `created_at`
- `updated_at`

Remote sessions, which run in the cloud, are the family whose metadata does include a status.